**How do I spot advisor threads when listing a session's threads?**

*Building a dashboard for Claude Managed Agents sessions. Which fields tell me a thread was an advisor consultation?*

Look at `agent` and `parent_thread_id`. In Managed Agents (beta), each consultation with the advisor, the model that the primary thread asks for guidance mid-turn, appears in the session's thread list. Its `agent` field is `{"type": "advisor", "model": ...}`, where `model` is the advisor model you configured, and its `parent_thread_id` is set to the primary thread. For an agent configured with `claude-opus-5-6` as advisor, `agent` would be:

```json
{"type": "advisor", "model": "claude-opus-5-6"}
```

Checking for `type` equal to `advisor` on that field lets the dashboard label consultation threads.